Three separate complaints reach the developer of a chess-coaching app: move commentary runs too long, simple positions consume a lot of reasoning tokens, and garbled game records produce paragraphs of apology. Her instinct is to lower one output limit and fix everything at once.

On the Claude API each goal has its own control:

- **Shorter visible commentary:** the prompt specifies the exact output shape, ideally with an example such as "Best move: Nf3. Reason: one sentence."
- **Less reasoning:** the effort parameter, `output_config.effort`, on models that expose it. Lower effort trades capability for cost, so it is tested on an evaluation set.
- **Early exit:** a stop sequence, registered as a sentinel like `<CANNOT_REVIEW>` that the model emits when it cannot proceed.

`max_tokens` serves none of these goals. The model never sees it, and reaching it cuts the response off mid-thought, so it remains only a backstop.